**Case study: a national legal platform for Indonesia, presented at Code w/ Claude 2026 Tokyo**

Ilham Firdausi Putra of Pasal.id spoke on the Builder stage at Code w/ Claude 2026 Tokyo, an event of keynotes, demos and conversations with the teams behind Claude. The talk was titled "How I built a legal platform for 280 million people at the Claude Code Hackathon." The agenda placed it in the afternoon, from 14:00 to 14:30 Japan Standard Time.

The session's description sums up the project through its builder, its tool, its timescale and its audience. A solo developer did the work, using Claude Code. The build took one week and happened at the Claude Code Hackathon. The result was a national legal platform, and the 280 million people named in the talk's title are Indonesians.

Two outcomes are reported in the same description. The platform went from an idea to "1M+ structured articles," meaning a million or more, and it also received national press coverage. These figures, like the one-week timescale and the count of 280 million Indonesians, are the session description's own account of the project.

Two separate events figure in the story. The Claude Code Hackathon is where the platform was built, while Code w/ Claude 2026 Tokyo is where Putra presented it.